The mobile attendee app is the customer-facing scenario in the React Native Meeting SDK reference of the partner-built Zoom plugin, part of Anthropic's knowledge-work-plugins repository. A user opens the iOS or Android app and joins meetings from a schedule shown inside it. The backend provides a short-lived Meeting SDK JWT (JSON Web Token). The app then calls `joinMeeting` with the meeting number, adding the passcode when one is required.